**`PermissionDenied` input fields**

A `PermissionDenied` hook in Claude Code, which runs after the auto mode classifier denies a tool call, receives the common hook input fields plus four more: `tool_name`, `tool_input`, `tool_use_id`, and `reason`, the denial reason. When the denied tool is an MCP tool, the input also carries the `mcp_server` object.

```json
{
  "session_id": "abc123",
  "transcript_path": "/Users/.../.claude/projects/.../00893aaf-19fa-41d2-8238-13269b9b3ca0.jsonl",
  "cwd": "/Users/...",
  "permission_mode": "auto",
  "hook_event_name": "PermissionDenied",
  "tool_name": "Bash",
  "tool_input": {
    "command": "rm -rf /tmp/build",
    "description": "Clean build directory"
  },
  "tool_use_id": "toolu_01ABC123...",
  "reason": "[Irreversible Local Destruction]"
}
```